A crop-insurance platform summarizes field reports through Amazon Bedrock. A teammate who works with the Claude API says the new name is simply `claude-haiku-5-5`, and the developer wonders whether to paste that into both of her Bedrock services.

She should not. Amazon Bedrock uses prefixed IDs for Claude Haiku 5.5, and the prefix depends on the endpoint:

- On `bedrock-mantle`, `anthropic.claude-haiku-4-5` becomes `anthropic.claude-haiku-5-5`.
- On `bedrock-runtime`, `global.anthropic.claude-haiku-4-5-20251001-v1:0` becomes `global.anthropic.claude-haiku-5-5`.

The new `bedrock-runtime` ID drops the date and the `-v1:0` ending. That endpoint also accepts a regional prefix in place of `global.`, for Claude Haiku 4.5 and Claude Haiku 5.5 alike. To confirm which regions each endpoint serves Claude Haiku 5.5 from, she checks AWS's model card for Claude Haiku 5.5.